A software engineer at an education startup needs to load a set of lesson-quality rubrics into his test tooling, and he wants to know what columns to expect. Each rubric in the `evals` directory of the GitHub repository anthropics/k12-teacher-skills is a CSV file with the same six fields:

- `ID` is the criterion's unique identifier, such as `P1` or `R3`.
- `Bucket` is its top-level category.
- `Criterion` is its short name.
- `What pass requires` is the specific, scoreable condition that constitutes a pass.
- `Notes` gives the rationale or design notes.
- `Conditional`, if non-empty, names the condition under which the criterion applies, such as `K-5`.

For scoring, the engineer finds the pass condition in `What pass requires`, and he can label each result with the row's `ID`.